To give an agent an instruction such as "Summarize X" once its Claude Managed Agents session exists, a developer sends the session a user message. The instruction is wrapped in a text block, the block goes in a `content` array, and the whole event is typed `user.message`. From a shell, with the session ID stored in `SID`, the `ant` CLI delivers it through the `--event` flag of `ant beta:sessions:events send`:

```sh
ant beta:sessions:events send --session-id "$SID" --event '{type: user.message, content: [{type: text, text: "Summarize X"}]}'
```